**"Your organization requires approval for this tool"**

When a Claude Agent SDK app's `canUseTool` callback receives the reason `Your organization requires approval for this tool`, the request is one that neither an allow rule nor `bypassPermissions` mode can approve automatically. Switching to `dontAsk` mode doesn't get it approved either: because that mode never prompts, the call is simply denied. The cause is a claude.ai connector tool that the organization has configured as `ask`.